Someone comparing the Claude API, Amazon Bedrock, Claude Platform on AWS, Google Cloud and Microsoft Foundry for reasoning budgets has only one question to ask of each platform: is the model listed at all? If it is, the label is predictable. Both 4.6 models, Claude Sonnet 4.6 and Claude Opus 4.6, come up as deprecated every time, while Claude Haiku 4.5 and Claude Opus 4.5 come up as available every time. This consistency describes extended thinking, the Messages API setting that combines `thinking.type: "enabled"` with `budget_tokens`.